While writing a small client for his agency's key-management tool, a freelance developer has the function that reads one key working. Next he needs the function that changes a key, and he goes looking for a separate URL with a word like "edit" in it.

The Claude API's Update API Key endpoint has no such suffix. It shares its path with Retrieve API Key, and the HTTP method tells them apart:

```
GET  /v1/organizations/api_keys/{api_key_id}
POST /v1/organizations/api_keys/{api_key_id}
```

The GET request retrieves information about the key with that ID, and the POST request updates it. His client can therefore build the URL once, filling in `{api_key_id}`, and choose the method per function. Enabling, disabling and revoking a key also use POST, but those operations append `/enable`, `/disable` or `/revoke` to the path; updating uses POST on the bare key path.